`/v1/messages` is the endpoint of the Messages API, which serves standard API calls for generating Claude responses. It is the endpoint to which the API's data handling eligibility applies. That eligibility has two parts: zero data retention, with restrictions applying to Covered Models, and HIPAA readiness.